# Self-Test: Predicting Fallback Speed After a Refused Claude Fast Mode Request

In each case, a Claude API request with `speed: "fast"` is refused. Server-side fallback means the API tries the next model, and client-side fallback means the SDK's refusal fallback middleware sends the retry. An entry names one fallback model.

**1. A server-side entry sets `speed: "fast"` on a model that has no fast mode. What comes back?**
The whole request fails with a 400 error.

**2. The same server-side entry names a model with fast mode, but your fast mode limit on it is 0 or already reached. Does the attempt slow down?**
No. That entry is fast only, so you receive the previous refusal.

**3. A client-side entry omits `speed`. Which speed does the retry ask for?**
It asks for `"fast"`. A model without fast mode answers with a 400 error. Should the retry get a 429 or 529 error instead, the middleware makes one more try with `speed` left off. An entry that states `"fast"` explicitly remains fast only.

**4. You want client-side retries at standard speed. Is `"standard"` the value to use?**
No. Give each entry a `speed` of `null`, which strips `speed` from the retry.

**5. You wrote the retry yourself. How do you get standard speed?**
Delete `speed` from the request. Keeping it is right only where you have fast mode on the fallback model, together with any beta that it needs.

**6. Does editing `speed` in your own retry affect a credit token?**
Removing `speed` leaves the token valid. Adding `speed` does not keep it valid.